**Q: What log line tells me the newly added Docker Compose host is really carrying traffic for our Claude Enterprise MCP tunnel?**

Look for `request completed` with status `200` or `202` in the `mcp-proxy` log of the new host itself.

To get there, start the stack from the deployment directory:

```bash
docker compose up -d
```

Check the connection, then test the tunnel with a tool call. One successful call may not be enough evidence: any connected tunnel client can receive a request, so another install may have handled it. Keep repeating the tool call until the entry appears in the added host's own log. An entry in the first host's log says nothing about the new one.